# Troubleshooting: blank names and incomplete group totals on a Claude apps gateway

**A row from `/effective` shows `null` for name and email.** On `GET /v1/organizations/spend_limits/effective`, `actor.name` and `actor.email_address` stay `null` until that principal has made an inference request through the gateway. The gateway has no user directory, and it learns these values from the user's own session JWT. The row's `user_id` is the OIDC `sub`, the stable ID from your identity provider (IdP).

**Requests aren't logged with a group after `billing_group_tag` was set.** A developer who signed in before the change needs to run `/login` in Claude Code. Without that, it can take up to `session.ttl_hours` for the sign-in to renew. Group logging also needs Claude Code v2.1.327 or later on developers' machines and gateway replicas.

**A `spend.metered` audit log event shows `billing_group_ignored: true`.** The IdP didn't send the group that the request named. Call `/effective` for that developer. Each row follows Anthropic's `SpendSummary` schema (one principal for one period, with the resolved cap, period-to-date spend, and `actor`), and the gateway adds a `groups` array of last-seen IdP groups. Compare that array with the developer's `attributionProject` setting, which names their billing group.

**Claude Desktop's Code tab isn't in the total.** First meet the conditions for applying `code` settings in the Code tab. Then put a setting such as `attributionProject` under the `code` key of a gateway policy, and rename every `cli` block to `code` in the same edit so that the gateway can start. Spend from Cowork, Chat, and other Code tab sessions can still be absent from the total.